Some organizations using Claude in Slack find that the Claude Tag usage page is unavailable and that they have no way to follow the normal procedure of entering a monthly spend limit there. That procedure doesn't apply when a reseller funds the organization's usage. The unavailable page is expected for any organization that bills through a reseller.